Permission to create and edit user profiles on Claude Platform on AWS stops short of requesting an enrollment URL. A principal holding the AWS IAM actions `CreateUserProfile` and `UpdateUserProfile` may call `POST /v1/user_profiles` and `POST /v1/user_profiles/{id}`. The longer path, `POST /v1/user_profiles/{id}/enrollment_url`, is checked separately and appears in CloudTrail as a Data event. To allow it, add `CreateUserProfileEnrollmentUrl` to the policy.